Two needs determine how a Google Cloud workload words its identity token request when federating to the Claude API. The token should be addressed to whatever audience gets registered with Anthropic, and it should contain the service account's `email` claim, since the federation rule ought to match on that claim. Each need has its own query parameter on the metadata server URL. Setting `audience=https://api.anthropic.com` handles the first, and adding `format=full` handles the second, giving `identity?audience=https://api.anthropic.com&format=full` at the end of the URL.